Before shipping a pet adoption matcher that reads shelter pages, its developer writes a config validator and needs the list of keys that page retrieval accepts.

In the Messages API, the `web_fetch_20250910` version of Claude's web fetch tool takes `type`, `name` and six optional parameters. `max_uses` limits the number of fetches. `allowed_domains` restricts fetching to listed domains, and `blocked_domains` forbids listed ones. `url_sources` can exclude URLs seen only in client-side tool results, `citations` enables citations, and `max_content_tokens` sets the maximum content length in tokens.

```json
{
  "type": "web_fetch_20250910",
  "name": "web_fetch",
  "max_uses": 10,
  "blocked_domains": ["private.example.com"],
  "url_sources": {"client_tool_results": {"type": "none"}},
  "citations": {"enabled": true},
  "max_content_tokens": 100000
}
```

The validator should reject a definition holding both domain lists, because they cannot be combined. It should also flag `use_cache` and `response_inclusion`, which require `web_fetch_20260309` and `web_fetch_20260318` or later respectively.